**Q: After `/fork` in Claude Code I get a single line of output, and it doesn't mention permissions anymore. How do I read it?**

That format arrived in Claude Code v2.1.216. `/fork` copies the conversation into a new background session, and its confirmation became one line with the copy's state, the name of its row in agent view (the research-preview `claude agents` screen), and its session ID for `claude attach`.

The ending `runs in the origin tree` or `edits this checkout` appeared only when the copy ran in the main working tree or edited the checkout you had open. Clicking the name backgrounded your current session and opened agent view in the copy's session. The line stopped restating the copy's inherited permission mode. Earlier versions printed several lines with no clickable name.